Claude Cowork uses an isolated virtual machine whenever it runs code on your computer. Two further limits apply: Cowork reads and writes files only in the folders that you connect, and its network access follows your egress settings. Cowork is the agentic feature of the Claude Desktop app for handing off multi-step tasks, offered on the Pro, Max, Ultra, Team and Enterprise plans on macOS, Windows and Linux (beta).